# Comparison: what the JWT sets and what the command line sets for ZoomVideoSDKBot

`ZoomVideoSDKBot`, from the Video SDK Linux session-join example in the partner-built Zoom plugin (Anthropic's knowledge-work-plugins repository), gets its join settings from two places. One is the command line. The other is the JWT, a token signed with the SDK secret. Knowing which place holds a setting shows where to change it.

| Setting | Command line | JWT |
|---|---|---|
| Session name | First argument | `tpc` claim, which must match |
| User name | Second argument | Not taken from the token |
| Token | Third argument | The token itself |
| Session password | Optional fourth argument | Not taken from the token |
| Host or participant role | No argument | `role_type` |
| SDK credentials | No argument | Used during generation |

**The password is an argument.** Append it after the token when testing with one, and omit it otherwise:

```bash
./ZoomVideoSDKBot "test-session" "Bot" "$JWT_TOKEN" "password123"
```

**The role belongs to the token.** A value of `role_type=1` makes the bot a host, while `role_type=0` makes it a participant. Changing roles therefore means supplying a different JWT. The example's Python helper takes the role as a parameter:

```python
jwt_token = generate_video_sdk_jwt(SDK_KEY, SDK_SECRET, SESSION_NAME, role_type=1)
```

**The credentials are used when the token is made.** The key goes into the payload as `app_key`, and the secret signs it. When the error is "Auth failed", the example's solution is to check the `SDK_KEY` and `SDK_SECRET` values in the JWT generation step.